During review of a pull request for a yoga-studio scheduling agent, someone spots both a resource name and a full URL in the Foundry part of the configuration and asks which one should stay. A self-hosted Claude Managed Agents server on the `foundry` provider takes one of the two, never both.

`inference.foundry.resource` (`CMA_INFERENCE__FOUNDRY__RESOURCE`) is the name of the Foundry resource. It suits the default route, where calls go to:

```
https://<resource>.services.ai.azure.com/anthropic
```

`inference.foundry.base_url` (`CMA_INFERENCE__FOUNDRY__BASE_URL`) is for reaching the resource at some other address, a proxy for example, and that URL ends in `/anthropic`. Neither setting has a default, and both apply to `foundry` only.

The studio's server calls the resource directly at the default address, so the reviewer keeps `inference.foundry.resource` and deletes the URL. Had a proxy been in the path, `inference.foundry.base_url` would have stayed and the resource name would have gone.